ZDR, short for zero data retention, is marked eligible for Claude's computer use tool, although restrictions apply to Covered Models. The tool is client-side: your application executes the desktop actions that Claude requests. As a result, the screenshots and files involved are captured and stored in your environment and not by Anthropic.